A sales analytics startup lets users upload spreadsheets and has Claude run calculations on them. The prototype worked on the first-party Claude API, but on Microsoft Foundry the uploads and the calculation requests both return a 400.

The cause is the deployment type. Foundry has two hosting options, Hosted on Anthropic and Hosted on Azure, and the startup chose Hosted on Azure. Four features work on Foundry only with Hosted on Anthropic: the code execution tool, the Files API, Agent Skills in the Messages API and programmatic tool calling. A Hosted on Azure deployment returns a 400 for each of them.

Using a Hosted on Anthropic deployment resolves the errors. The same four features are also generally available on the Claude API and Claude Platform on AWS. Amazon Bedrock and Google Cloud Vertex AI do not support any of them, so neither is an alternative for this design.